**I'm new to administering Claude Enterprise. If Security Center marks one of our controls as failing, will it actually help me fix it? A colleague said it points you to the setting.**

Your colleague is right. When a control fails in Claude Enterprise's Security Center, you can see two things: why that control matters and where to change it. The first explains the reason to care about the failure, and the second directs you to the place where the setting can be adjusted. Each control also displays its current value, plus a recommended value where one configuration is clearly better, which helps you decide what to change the setting to.